What a project's requests are worth at rate-card prices, before any discount, is a number that will not reconcile with an invoice. It comes as a decimal string in the currency's minor unit and turns null under the same conditions as `estimated_overage_spend`: spend reporting not enabled for the organization, or spend data temporarily unavailable. The unit is identified by an uppercase ISO-4217 code, "USD" whenever at least one amount is present and null otherwise. In responses from `GET /v1/organizations/analytics/projects` (beta Get Project Usage, Claude Enterprise, `read:analytics` key), these are `attributed_list_price` and `currency`.